**A leftover `fixtures.zip` blocks the plugin upload**

Test data saved as `fixtures.zip` inside a plugin folder gets the whole upload refused, since the Claude Enterprise Plugins API allows no contained file whose name ends in `.zip`. A packaged MCP server named `tracker.mcpb` or `tracker.dxt` is permitted in the same place. When the plugin is itself sent as an archive, three more conditions apply to that outer file: no encryption, no symbolic links, and a compression method of either STORE or DEFLATE.